**Q: I just opened the element templates in Anthropic's claude-for-legal repo. Can I treat those lists as the law and map my evidence straight onto them?**

No. The file `litigation-legal/skills/claim-chart/references/element-templates.md`, used by the claim-chart skill in the litigation-legal plugin, gives baseline element lists for common civil causes of action, including securities, antitrust, employment and trade secret/IP claims. An element is one of the things a party must establish for a claim. The file states its own limit in bold: "These are a baseline, not the controlling law." What controls is the pattern jury instruction in your jurisdiction (CACI in California, NYPJI in New York, the federal circuit's pattern charge, or a state-specific pattern) or the governing statute. Confirm the elements against that authority before mapping anything, and edit the list if your jurisdiction adds, drops or rewords one.